**New to this. How do I get project-artifact to make my first status page, and what do I have to give it?**

In Claude Code, run the plugin's command:

```
/project-artifact
```

You can also skip the command and simply ask for a status page for your project. Either way, point Anthropic's project-artifact plugin at the project's sources, for example the repo and its pull requests, a tracker, or a design doc. From there the plugin builds the page, publishes it, and tells you the URL where it now lives.